"Encrypted end to end," reads the architecture note that a developer at an elevator-maintenance company wrote about the link between claude.ai and the private service-log server. A colleague points out that the server listens on plain HTTP.

The note overstates things. The link is an MCP tunnel in Claude Enterprise, which lets members use a private Model Context Protocol (MCP) server as a custom connector. TLS encrypts each request from Anthropic to the proxy, the `mcp-proxy` container in the company's network. The proxy decrypts the request and forwards it along a route, which points to the server's internal HTTP or HTTPS URL.

When that URL starts with `http://`, the hop from the proxy to the MCP server is unencrypted. The developer can either describe that hop accurately in the note or serve the MCP server over HTTPS and point the route there.